**An error under a number that was saved long ago**

An admin of Claude for Government may see an error beneath a value that was saved earlier. This marks the number as out of range, and members are unaffected by an error on a saved value. Typing `1e3` no longer works either: the plain form `1000` is required in settings, seats, and seat tiers. Both behaviors came from a breaking change to the Admin Console in release 2026.11.10.1.